**Q: I'm piecing together a timeline of Anthropic's API features. Which Claude models could you use with batching on day one, and was it a finished release?**

When Anthropic launched the Message Batches API on October 8, 2024, it supported three models on the Anthropic API: Claude 3.5 Sonnet, Claude 3 Opus and Claude 3 Haiku. The release was a public beta at that point. The Message Batches API lets developers submit large groups of queries for asynchronous processing at a 50% discount compared with standard calls. General availability came later: an update from Anthropic dated December 17, 2024 said the API was Generally Available on the Anthropic API.